**Keeping a Claude Desktop feature off when the admin console allows it**

An administrator can keep certain Claude Desktop features disabled on one computer even when server-managed settings from the admin console permit them or don't mention them. The off value goes in that computer's highest-ranked MDM policy or managed settings file, and not in a user-level `HKCU` registry value. Four keys work this way. On Claude Desktop v4.4212.0 or later, they are `browserExternalPageTools`, `disableMobileSimulatorTools` and `disableBrowserExternalNavigation`. On v5.1231.0 or later, `disableRemotePreviewScripts` does the same for the Browser pane. The feature returns only after the value is deleted from every place that sets it.